Storing a plugin version and serving it to members are tracked as distinct happenings in Claude Enterprise. On the Compliance API Activity Feed, any stored version is marked by `claude_plugin_version_created`, and uploading a new version to an existing plugin is marked by `claude_plugin_updated`. An alert meant to fire when members are moved to another version, as in a rollback or promotion through the Plugins API, belongs on `claude_plugin_served_version_updated`.